**I never ran `terraform destroy`, I just edited the channel ID. Why is my Claude Tag plan failing on deletion protection?**

Editing the ID counts as a destroy. Three actions destroy the `anthropic_beta_claude_tag_slack_channel` resource: running `terraform destroy`, deleting the resource block, and changing the `slack` argument, which holds Slack's own workspace and channel IDs. Your edit was the third.

As long as the resource's `deletion_protection` argument is `true`, the plan fails for any of the three. The failure stopped an apply that would have removed the old channel from Claude Tag, with its sessions and memory, irreversibly. This applies to the Claude Tag beta, which only Claude Enterprise organizations can use.